Three questions, the ones a professor is most likely to lead with, are picked out for the student at the end of a practice drill under the heading "Questions likely to come up in class." A second list, headed "Before class tomorrow," holds specific items to re-check, for instance facts the student got wrong or a rule they could not state. Both lists belong to the post-drill summary of the `cold-call-prep` skill in the Law Student plugin of Anthropic's claude-for-legal repository.